A sysadmin keeps Claude Code's Remote Control running on a lab machine under a service manager, and she wants the manager to bring it back up whenever it stops or fails to start. For that she needs exit codes that say what happened.

Since Claude Code 2.1.325, `claude remote-control` exits with status 4 when it stops by itself. Single-session runs are the exception and still exit 0. When the command can't register, it exits with status 69. These statuses exist so that a service manager can start it again, which means she can configure her manager to restart the process on 4 and on 69 while treating 0 from a single-session run as a normal finish.